Claude 3D Builds is a feature of Claude for designing objects in three dimensions. A user describes an object they want to make, and Claude designs a 3D model of it. The user can then refine that model, test it, and build it. Anthropic introduced the feature in beta on Dec 21, 2026, and presents it in three steps named "Design it," "Try it," and "Build it."